`hello_server.py` is the sample Python MCP server in the Claude Platform MCP tunnels quickstart (research preview). It creates an `MCPServer` named `hello-server`, registers one tool called `hello` with the `@mcp.tool()` decorator, and runs on port 9000 using the `streamable-http` transport with `stateless_http=True`.

```python
from mcp.server import MCPServer

mcp = MCPServer("hello-server")


@mcp.tool()
def hello(name: str = "world") -> str:
    """Say hello to someone."""
    return f"Hello, {name}!"


if __name__ == "__main__":
    mcp.run(transport="streamable-http", host="0.0.0.0", port=9000, stateless_http=True)
```